**Q: If SK Telecom was already ranked first for customer service, what was left to fix? I'm curious what pushed them toward AI at all.**

Anthropic's case study describes two gaps. SK Telecom's traditional call centers operate only 9-6, Monday through Friday. Customer preferences also split by age: older customers prefer phone support, while younger ones gravitate toward chat.

SK Telecom (SKT) had built its reputation on rapid response times and on personalized support through regional call centers that accommodate different dialects and cultural nuances. It faced mounting pressure to keep that standard while bridging the gaps. Eric Davis, Head of AI Tech Collaboration Group at SKT, described the existing speed this way: "If I call in, I can probably talk to a person within minutes versus having to wait on hold for 30 minutes."